A Project in Claude Security (beta, for Claude Enterprise accounts) is the unit of access control and billing. To create one, open Claude Security from the Security icon in the left sidebar of claude.ai or go to claude.ai/security, click "New project", and give it a name. A Project holds up to eight repositories, from GitHub or from other Git providers. Each repository can optionally be given a branch, a folder scope, and excluded folders.